No inbound path from the outside is needed when a Claude Managed Agents (beta) agent uses an internal-only Model Context Protocol (MCP) server, provided that the self-hosted sandbox worker does the connecting. Some data leaves your network all the same: Anthropic sees the tool definitions on the agent, what each call sends as input, and what the worker returns. You get this arrangement by skipping the MCP connector, letting the worker act as the MCP client, and declaring each of the server's tools as a custom tool.